**Which endpoint does `CreateAccountRateLimitIncreaseRequest` map to? I want to script limit increases.**

There's no public one. On Claude Platform on AWS, neither `CreateAccountRateLimitIncreaseRequest` nor `ListAccountRateLimitIncreaseRequests` has a public API route, so searching for a public route that maps to them turns up nothing. They govern **Request higher limits** on the Claude Console's **Rate limits** page: the list action covers seeing the button, and the create action covers submitting a request.

When you grant them, remember that both are account-scoped. An IAM statement whose `Resource` is a workspace ARN does not grant either action. Write the statement with `Resource: "*"` instead.